**Whose thinking Claude Opus 5.5 reads**

Claude Opus 5.5 reads replayed `thinking` blocks from Claude Opus 5, from earlier Opus, Sonnet and Haiku models, and from Claude Sonnet 5.5 and Claude Haiku 5.5, on every platform that offers both models involved. It does not read blocks from Claude Fable or Claude Mythos models. A move from Claude Fable 5.1 to Claude Opus 5.5 is therefore a downgrade: the Claude API drops the unreadable blocks with the reason `model_binding_mismatch`, and the request returns 200.